**Q: Why do the names `docs` and `search` show up in two files in the Claude Enterprise MCP tunnel configs for Docker Compose? Can I delete the duplicates?**

Keep both, because every route to a server is listed twice. The proxy config holds the name together with its internal URL, and the tunnel client config holds the name alone.

```yaml
# config/mcp-proxy.yaml
routes:
  docs: http://docs-mcp.example.corp:8080
  search: http://10.0.12.7:9000
```

```yaml
# config/tunnel-client.yaml
servers:
  - name: docs
  - name: search
```

`docs` and `search` are sample routes, so replace them with your own in both places: under `routes` for the proxy and under `servers` for the client. When you create another install of a tunnel that already exists, give it the same routes as the existing one.